**Which classes belong on a retry list?**

Three Claude API failure categories are worth another attempt: rate limiting, server-side errors and network failures. A 429 that comes from a spend cap should be excluded. The Anthropic SDKs retry 429 and 5xx errors automatically, adjustable with `max_retries`. Custom handling uses these class names:

| SDK | 429 | >=500 | Network |
|---|---|---|---|
| Python, TypeScript, Ruby | `RateLimitError` | `InternalServerError` | `APIConnectionError` |
| Java | `RateLimitException` | `InternalServerException` | `AnthropicIoException` |
| PHP | `RateLimitException` | `InternalServerException` | `APIConnectionException` |
| C# | `AnthropicRateLimitException` | `Anthropic5xxException` | `AnthropicIOException` |